Two weeks after launch, the product owner of a booking assistant hears that answers seem worse than they were, and finance has noticed that the bill is climbing. She has impressions from both sides and no measurements. Datadog Agent Observability is built to supply them for agents running in production. Per Datadog's description on the Claude Marketplace, it traces every workflow step and monitors four signals: output quality, latency, token usage and errors. Datadog names three purposes for this monitoring, which are catching regressions, detecting drift and controlling costs. In her case, the output quality signal speaks to the complaint about worse answers, and the token usage signal speaks to the question from finance. The step-by-step traces show what the agent did in each workflow.